**Q: For call queue policies in Zoom Phone, adding, updating and removing all seem to share one path and differ only by HTTP method. Have I got that right?**

You have. The Zoom Phone API keeps a call queue's policy subsettings at `/phone/call_queues/{callQueueId}/policies/{policyType}`, where `callQueueId` identifies the queue and `policyType` the type of policy. POST adds a policy subsetting to the queue (`addCQPolicySubSetting`), PATCH updates one (`updateCQPolicySubSetting`), and DELETE removes one (`removeCQPolicySubSetting`). The three operations belong to the Call Queues tag in the Phone API reference of the partner-built Zoom plugin in Anthropic's knowledge-work-plugins repository. That reference advises checking the Zoom API Hub operation page for the exact scopes before implementation.